# Version Timeline for `drawParticipant` in the Zoom Layers API

In the Zoom Apps SDK's Layers API, `drawParticipant` places a participant's video feed on the canvas:

```typescript
drawParticipant(options: DrawParticipantOptions): Promise<GeneralMessageResponse>
```

Several of its options carry minimum versions in the Layers API reference of the Zoom plugin in anthropics/knowledge-work-plugins. A cutout, typed as `ParticipantCutoutShape`, is the shape to which the video is cropped.

- **v5.9.3+**: the `cutout` parameter, which defaults to the context's default shape, and the `"person"` shape, which cuts out the background with AI segmentation.
- **v5.10.6+**: the Zoom Client version that the Layers API (v1.5) as a whole requires.
- **v5.11.0+**: the `"rectangle"` shape, a rounded rectangle.
- **v5.11.3+**: four more shapes, namely `"standard"` (full uncropped video), `"circle"`, `"square"` and `"verticalRectangle"`.
- **v5.13.5+**: `cameraModeMirroring`, a boolean that mirrors video in camera mode and defaults to `false`.

According to the reference, every shape has 30px rounded corners apart from `"standard"`, whose corners are squared.

The remaining options have no version mark. Horizontal position `x` and vertical position `y` both start at `"0px"`. Both `width` and `height` default to `"100%"`, and the aspect ratio is maintained. Stacking order is set by `zIndex`, which defaults to `1`, with higher numbers drawn on top.

One parameter has been superseded. `participantId` is deprecated, and calls should name the participant with `participantUUID`, the meeting-specific participant identifier.